**Timeline: what exists after each call of an outcome run (Python SDK)**

An outcome in Claude Managed Agents gives a session a target and a rubric, which is a markdown document of scoring criteria. The feature is in beta (header `managed-agents-2026-04-01`) on the Claude API, Claude Platform on AWS, and Claude Models on Google Cloud (Anthropic managed).

**Moment 0.** An `agent` and an `environment` already exist, because both are created separately from the session. The rubric is saved at `/tmp/rubric.md`.

```python
from pathlib import Path
from anthropic import Anthropic

client = Anthropic()

# Moment 1
rubric = client.files.upload(file=Path("/tmp/rubric.md"))

# Moment 2
session = client.beta.sessions.create(
    agent=agent.id,
    environment_id=environment.id,
    title="Financial analysis on Costco",
)

# Moment 3
client.beta.sessions.events.send(
    session_id=session.id,
    events=[
        {
            "type": "user.define_outcome",
            "description": "Build a DCF model for Costco in .xlsx",
            "rubric": {"type": "file", "file_id": rubric.id},
            "max_iterations": 5,
        }
    ],
)
```

**Moment 1.** The Files API holds the rubric, and `rubric.id` identifies it.

**Moment 2.** The session exists but has no outcome yet.

**Moment 3.** The agent begins on receipt of `user.define_outcome`. There is no fourth call, since a user message event is not needed to get work going.

Moments 2 and 3 can be merged. Placing a single `user.define_outcome` event in `initial_events` on the create request creates the session and starts work in one call. Java and PHP spell that field `initialEvents`, while C# and Go spell it `InitialEvents`.

**Afterward.** A session is a stateful resource, and its transcript persists until you delete it. Outcomes are not eligible for zero data retention (ZDR), with one exception: self-hosted Managed Agents under Legacy ZDR.